`artifactsEmbeddedVideosEnabled` lets artifacts in Claude Desktop on 3P (third-party mode) play videos from YouTube, Vimeo, Loom, and Google Drive. Each player loads straight from its own site, so a firewall has to allow these hosts, along with the hosts that serve their videos:

```
www.youtube-nocookie.com
player.vimeo.com
www.loom.com
drive.google.com
```